Research is a Claude feature that searches across multiple sources and produces a complete report. For trip preparation, it suits questions about a destination's customs, etiquette and practical details before arrival. A traveler heading to Lisbon could use Research to learn about tipping culture, restaurant etiquette, how transit works and common tourist mistakes, getting a picture drawn from several sources instead of a single travel blog.